"Clean up promotional emails" is a Claude Academy use case for Claude in Chrome. As the title says, it covers using Claude in Chrome to clean up promotional emails. Claude Academy lists it at 15 minutes and places it on the use cases page, academy.claude.com/use-cases, under the heading "More ways to use Claude".